A wedding-photography platform compared two logs from its in-app coding helper. One user described a gallery widget fully in the opening message. Another typed "add a gallery," then supplied the grid size, the caption rule, and the mobile layout across six more messages, and that session consumed more tokens.

The pattern matches how Claude Sonnet 5 tends to behave. Ambiguous or underspecified prompts conveyed progressively over multiple user turns tend to be relatively less token-efficient than a well-specified description given upfront, and they sometimes reduce performance too. This is a tendency, so individual sessions can vary.

The remedy lies in the product's design. The platform can ask users for the task, the intent, and the relevant constraints before sending anything, then deliver all of it to Claude Sonnet 5 in the first human turn. A clear, accurate opening description can help minimize extra token usage after user turns.